Ravi runs a code-review agent for his team and wants it to keep its other tools while losing the ability to write. He also wonders whether he could leave writing on and have a person confirm each use.

Both choices are made in one place in the Anthropic Terraform provider's `anthropic_beta_agent` resource, which defines a Claude Managed Agents agent. The `write` tool is configured under `tools.agent_toolset_20260401.configs.write`, and it accepts two optional attributes. `enabled` is a Boolean that says whether the tool is enabled and available to Claude, and it overrides the toolset's `default_config` setting. `permission_policy` controls whether calls to the tool are auto-approved or require confirmation.

To remove the tool, Ravi sets `enabled = false` in the `write` config, and that value wins even when `default_config` enables tools. To keep the tool and govern its approval, he sets `permission_policy` there instead.